# FAQ: Sending Custom Tool Output Back to a Claude Managed Agents Session (Python)

**My client ran the tool. How does the agent get the output?**

Custom tools in Claude Managed Agents (beta) run in your client, so you return the output as an event. With the Anthropic Python SDK, send a `user.custom_tool_result`:

```python
client.beta.sessions.events.send(
    session_id=session.id,
    events=[
        {
            "type": "user.custom_tool_result",
            "custom_tool_use_id": "sevt_abc123",
            "content": [{"type": "text", "text": "All 42 tests passed."}],
        }
    ],
)
```

**Where does `sevt_abc123` come from?**

It stands for the `id` of the `agent.custom_tool_use` event that requested the call. In a streaming loop, that value is `event.id`.

**What shape does `content` take?**

It is a list of content blocks. Text output goes in a block of the form `{"type": "text", "text": "..."}`.

**I see `tool_use_id` in some code and `custom_tool_use_id` in other code. Which is right?**

Both are, for different events. An approval decision is a `user.tool_confirmation`, and it names the call with `tool_use_id`. A result is a `user.custom_tool_result`, and it names the call with `custom_tool_use_id`. For a given call, the two fields hold the same `agent.custom_tool_use` event ID.

**When do I send both?**

You send both when the event's `evaluated_permission` is `"ask"` and the call is approved. Obtain the decision, then send the confirmation before doing anything else:

```python
client.beta.sessions.events.send(
    session_id=session.id,
    events=[{"type": "user.tool_confirmation", "tool_use_id": event.id, "result": "allow"}],
)
```

After an approval, run the tool and send its result. If the approver refuses, send `"result": "deny"`, leave the tool unrun and send no result. Permission policies on custom tools need `anthropic` 2.19.0 or later.